**What thinking block clearing costs you**

*I found thinking block clearing for the Claude API and it looks like free savings. Any reason not to use it everywhere?*

It has two costs. Thinking block clearing removes the blocks holding Claude's reasoning from earlier turns, and that does save money, because retained blocks are billed as input at the full thinking length while dropped ones aren't billed. The first cost is that Claude no longer has that earlier reasoning. The second concerns prompt caching: the cache misses from the first cleared block onward. If you depend on caching to bill earlier turns at the cache read rate, compare the tokens you remove against the cache hits you give up.